**Q: Since the new unified Claude experience blends chat and Cowork into one conversation, can I still tell chat activity from agentic sessions in the Analytics API?**

Yes. For Enterprise organizations, the Analytics API's member, skill, and connector rows have a `chat_cowork_unified_metrics` object for the new unified Claude experience (Chat and Cowork unified in admin settings). The object has two parts:

- `chat` holds chat activity.
- `sessions` holds cloud sessions and use of the Cowork desktop app.

The daily summaries also add daily, weekly, and monthly active user counts for the new experience, such as `chat_cowork_unified_daily_active_user_count`. If your scripts compare responses with a fixed list of fields, add these new fields to that list.